Luis is the site reliability engineer responsible for his company's Claude apps gateway deployment. During a database failover drill, Postgres is unreachable for a short while, and the gateway's readiness check stops reporting ready. His monitoring reacts to that check, so a brief switch between database servers turns into a page for the on-call engineer.

The Claude apps gateway has an option for riding out such a gap. Claude Code 2.1.282 (September 24, 2026) added `store.readiness_grace_seconds` to the gateway, so that `/readyz`, its readiness endpoint, can stay ready through a short Postgres outage. A database failover is the example case. Luis sets `store.readiness_grace_seconds` for the gateway to cover the brief interruption he measured in the drill. The option is meant for short outages of that kind.